**Structuring annotation without supplying answers**

Below-level students can be given a frame that guides how they annotate a document, as long as it holds prompts and leaves the answers for them to write. One such frame covers Source, Occasion, Audience, Purpose and Subject, abbreviated SOAPS. Another covers Historical context, Audience, Purpose and Point of view, abbreviated HAPP. Both appear among the acceptable below-level scaffolds in the social studies reference file of `k12-lesson-differentiation`, a skill in Anthropic's anthropics/k12-teacher-skills repository.